**Headroom on Claude Opus 5 says little about Claude Fable 5.2**

A team sees spare token capacity on `claude-opus-5` and concludes that renaming the model to `claude-fable-5-2` is safe for production. The reasoning has a gap. That spare room was measured against an allowance belonging to Claude Opus 5, and Claude Fable 5.2 is counted separately, with fewer tokens allowed at the team's tier and at every other tier. The figure to review before moving live traffic is the Claude Fable 5.2 rate limit.